**Q: We're choosing a language for a new Claude service and want built-in refusal retries. Does that narrow our options?**

You have seven SDKs to pick from. The middleware for client-side fallback, which retries a refused request on the next model in a list you supply, ships in the Claude SDKs for Python, TypeScript, C#, Go, Java, PHP and Ruby. In each, you add it to the client with your fallback models and call the beta Messages method, since the feature is in beta. Names and options vary by language, and Anthropic's client-side fallback reference gives them for each SDK. A service that skips the SDK and calls the API over HTTP writes its own retry.